**Post-push updates from Claude Tag**

Claude Tag can report in the Slack thread every time it pushes to a GitHub pull request that it is watching and fixing. Include the request in the task, with a line like this one:

```text
Post here after each push saying what changed and why.
```

These posts let you keep up with the pull request from the thread, with no need to open GitHub while Claude addresses CI failures and review comments.